**Trying out a customer-managed key before EFS is on**

*I figured Access Transparency only starts with EFS itself, so I can attach a key or bucket as a trial and undo it later. Right?*

Not in the organization that carries your Enterprise Frontier Safeguards (EFS) customers' traffic. Attaching a bucket or a customer-managed key to a workspace turns on Access Transparency, the Compliance API record of Anthropic personnel's access to your data, and it stays on for that workspace permanently. Turning on EFS or turning off Anthropic Human Review has the same effect, in new and existing workspaces alike.

Your trial may also be rejected: Anthropic can refuse either attachment while Human Review is on. Only registering a bucket, without attaching it, doesn't turn on Access Transparency.